**Q: I thought Claude Desktop only ran on Mac and Windows. My workstation runs Ubuntu. Am I out of luck?**

No, Ubuntu is covered. Claude Desktop v1.17377.1, released on 2026-06-30, added Linux support. With that release the app became available for Debian and Ubuntu, on both x64 and arm64 processors, and it was installable as a .deb package. Those two distributions and two architectures were the ones the release named. A week later, v1.19367.0 (2026-07-07) added automatic updates on Linux through the Anthropic apt repository, so that new versions arrived with `apt upgrade`, and through unattended upgrades where those were enabled.